A bootcamp student has abandoned a practice project and wants the Claude Code conversations that went with it gone today. She started browsing the folders under `~/.claude/projects/` to work out which files to remove by hand.

The command for this is `claude purge`, which deletes a project's transcripts and related state:

```bash
claude purge
```

Transcripts are the JSONL files in which Claude Code saves each session. Left alone, they age out under the retention sweep rules, with a retention period of 30 days by default that the `cleanupPeriodDays` setting in `settings.json` changes. `claude purge` is for removing a project's data sooner than the sweep would. It also covers the project's related state, which goes beyond the transcript files that she was hunting for.